`client.beta.organization.claude_tag.bundles.credentials.delete` in the Anthropic Python SDK removes a credential that isn't read-only from a Claude Tag Bundle, using the Claude Tag API (beta, Claude Enterprise only). It takes the credential ID and `bundle_id`. The response returns the deleted ID in `bundle_credential_id`, spelled `bundleCredentialId` in Java, `bundleCredentialID` in PHP, and `BundleCredentialID` in C# and Go.

```python
client = anthropic.Anthropic()

deleted = client.beta.organization.claude_tag.bundles.credentials.delete(
    "apc_01SvpyRQK3nN6eH9uhRA7n1q",
    bundle_id="capp_011CZkZjLP1cWxj5EtMmdgbq",
)
print(deleted.bundle_credential_id)
```